An auction house's lot description tool sometimes runs many lookups for one antique clock. The developer added "search at most three times" to the instructions and now wants a guarantee that the number holds.

Instructions and limits do different jobs with Claude's web search tool. On a supported model such as `claude-opus-5-6`, the system prompt steers triggering: it can encourage Claude to search more readily or to prefer answering directly. It does not enforce a count. The enforced cap is `max_uses`, which limits the number of searches in a turn and is set on the tool itself in a Messages API request:

```python
tools=[{"type": "web_search_20250305", "name": "web_search", "max_uses": 3}]
```

This Python entry uses the basic version, `web_search_20250305`. The developer can keep the steering text alongside it. Claude Managed Agents, where web search is on by default, does not offer `max_uses`.